Whether `.beta` belongs in your Python call for an end customer's Verification Portal enrollment link depends on the platform. With Claude Platform on AWS it does, and the method is `client.beta.user_profiles.create_enrollment_url()`. For the standard call, leave `.beta` out and go through `user_profiles.action_urls` on the Anthropic SDK client, giving it the ID of the customer's user profile:

```python
action_url = client.user_profiles.action_urls.create(
    "uprof_011CZkZCu8hGbp5mYRQgUmz9",
    action={"type": "enroll_end_user"},
)
```

The link to hand over is `action_url.url`.